The Claude Code Analytics API tracks Claude Code sessions, code changes, and tool usage for organizations that use the Claude Platform. Its metrics are daily and reported for each user: sessions, lines of code, commits, pull requests, tool acceptance, and estimated cost by model. It is part of the Admin API, so requests use a Console Admin API key (`sk-ant-admin01-...`). An organization admin creates that key on the Admin keys page in the Claude Console.